**How an interactive Claude Code session flags a lower-ranked advisor**

Suppose you are working interactively in Claude Code and your advisor model is ranked under the main model that runs the session. The main model gets no advisor on its requests, yet subagents may keep using that advisor and may consume more tokens. Claude Code reports both points in one notification: `Advisor will not activate on the main model (advisor is less capable). Subagents may still use it and may use more tokens · /advisor`.